Strict mode, the `strict: true` setting that holds Claude's tool inputs to a JSON schema, is unavailable for two toolset entries on the Claude API. One is `computer_toolset_20260801`, the entry for computer use. The other is `browser_toolset_20260801`, the entry for browser use. Neither accepts the property, and the consequence of adding it is more than having it ignored: the request is rejected. Setting it on just one of the two entries is enough to cause the rejection.